**Q: My plan is to create a fresh Slack channel and attach a Claude Tag Bundle to it through the API, which should set the channel up automatically. Will that work?**

It won't, because attaching a Bundle (a named set of access for Claude) never sets up a channel. Setup has to come first. The Claude Tag API gives IDs only to Slack channels and workspaces that are already set up, and the attach request needs one of those IDs: `slch_` for a channel or `slws_` for a workspace. Get the channel set up for Claude Tag, find its `slch_` ID, and then attach the Bundle. This API is in beta and restricted to Claude Enterprise organizations.